# The Parts of the Windsor.ai for Organic Traffic Plugin

Windsor.ai for Organic Traffic is a plugin in the Claude marketplace. It lets a user report on organic search and website traffic from inside Claude, with the data coming through Windsor.ai. The marketplace listing carries an "Add to Claude" button, which is how the plugin is installed.

The plugin bundles four kinds of component.

**A connector.** The connector is named Windsor Organic Traffic, and it connects to mcp.windsor.ai.

**Six skills.** Three of them are named for a single Google product: `google-analytics-4`, `google-business-profile` and `google-search-console`. The `organic-traffic-get-started` skill handles setup, `organic-traffic-insights` works across data sources, and `seo-tools` reads data from search engine optimization (SEO) tools and webmaster tools.

**Slash commands.** Each command is written with a leading slash and carries out one defined job. The `/review-replies` command is an example. It looks for Google Business Profile reviews that have no reply from the owner, writes draft replies, and publishes them only once the user has approved them. The other commands are `/find-traffic-drop`, `/index-check`, `/page-speed-check` and `/seo-report`.

**An agent.** The agent is called `organic-traffic-analyst`. Its description in the listing presents it as an organic search and SEO analyst for Windsor.ai, meant for work that takes several steps and spans Google Search Console, Google Analytics 4 (GA4), Google Business Profile, Bing Webmaster Tools, PageSpeed Insights and the SEO tools.

In total, the plugin contains one connector, six skills, five commands and one agent.